**What does Claude Code do if Claude tries a dangerous delete while I'm in plan mode?**

By default, `plan` mode asks for your approval of a critical-path removal, which is an `rm` against a target Claude Code treats as critical, such as your working directory itself.

One exception applies when two conditions hold together: the auto mode classifier is reviewing commands during planning, and no bypass permissions are available. Claude Code then treats the removal the way `auto` mode does. For a removal the classifier doesn't decide, that means a terminal prompt with a time limit, or a denial where that prompt isn't available, such as outside the terminal. The time limit and the `auto` denial outside the terminal apply in Claude Code v2.1.281 and later.